**Our Grid has a #launch channel that Sales and Engineering both use from their own workspaces. I only administer Engineering. Can the Sales side change what Claude does in there?**

Yes, other workspaces affect a channel that is shared across Slack Enterprise Grid workspaces, in two ways. First, Claude can be on in #launch because it is turned on for the same channel under the Sales workspace. Second, sharing a channel with another workspace changes which Claude Tag Bundles apply in it. A Bundle is a named set of access, such as connectors and repositories. Claude might also use only your Slack defaults, the organization-wide values set in claude.ai, regardless of what the Claude Tag API returns. That API is in beta and limited to Claude Enterprise organizations.